An exact match between saved and re-encoded request JSON is the check that a restore worked in the Anthropic Go SDK. Below, `b` came from `json.Marshal(original)` on an `anthropic.MessageNewParams`. The comparison prints `true` because the restored value now marshals to the stored bytes, not to what its fields hold. The call responsible is `param.SetJSON`, added in v1.20.0, which follows `UnmarshalJSON`.

```go
var params anthropic.MessageNewParams
if err := params.UnmarshalJSON(b); err != nil {
	panic(err)
}
param.SetJSON(b, &params)
b2, _ := json.Marshal(params)
fmt.Println(string(b) == string(b2)) // true
```